**If I make a project in Cowork, do I have to recreate it in Chat? And can my teammate open it?**

You don't need to recreate it. In the Claude Desktop application on Claude for Government, Chat (simple conversations) and Cowork (longer tasks with a local workspace folder) draw on one list of projects, so a project you set up in one appears in the other.

Your teammate won't see it, because projects are not shared between users. A Claude for Government project is stored in the application data directory on your own device, along with the instructions, links, and folder references you add to it. There is no service-side project store.